A steering committee ordering the work of a multi-year modernization program needs a comparison across many systems, while a VP of Engineering heading into a budget meeting needs a brief grounded in facts about one system. The code-modernization plugin for Claude Code serves both through `modernize-assess`. The committee's heat-map comes from Portfolio mode (`--portfolio <parent-dir>`), which covers every immediate subdirectory of the given directory. The VP's brief comes from Single-system mode.